**Q: I built a skill with a script in Claude Code, and now a colleague wants it in regular chat on claude.ai. Will the script come along? Anything to change?**

The script comes along. In chat on claude.ai, the skill's entire folder is copied into the code execution sandbox, scripts included.

Check how `SKILL.md` refers to the script. Claude Code and Cowork replace the `${CLAUDE_SKILL_DIR}` placeholder with the skill's folder at load time, as in `python3 ${CLAUDE_SKILL_DIR}/scripts/render.py`. For chat on claude.ai, the path should also be readable relative to `SKILL.md`, such as `scripts/render.py`.

Look at the language too. Chat on claude.ai offers what its code-execution environment provides, while Claude Code uses what's installed on your machine.